A member named Grace reports that her Claude Desktop behaves differently from that of the colleague at the next desk. The administrator handling the ticket would normally expand settings one at a time and guess which level is responsible.

In Claude for Government, **Compare config across levels** is the faster tool. Selecting it on the Config page shows every setting side by side across the full chain: the Anthropic default, the tenant, tenant-wide group settings, the organization, and organization group settings.

The administrator types Grace's name into the search box above the table to see what settings apply to her. Selecting a row shows how its final value was reached. Repeating the search with the colleague's name shows where the two differ, which can happen when different directory groups apply to them.